The head of legal at a software company liked the analysis in Claude's first outside counsel review, but the talking points didn't read like her team's memos. She also didn't want to challenge a partner on an entry and find out she had it wrong.

Claude Cowork offers a simple step for each concern. To fix the style, she drops a prior partner-review memo into the working folder, the folder Claude reads from, and Claude matches its structure and tone. To know where to double-check, she adds this to her prompt:

```
flag anything you're not confident about
```

The flags tell her which entries to verify against the invoice before she raises them with the firm.